The developer at a public aquarium is ready to write a script that labels claude.ai projects by exhibit budget, but is blocked: there is no category to label with and no credential to call the API. The question is whom to ask for each.

For project tags, a beta feature of Claude Enterprise, setup involves two roles once the organization has access to the feature:

1. An **organization owner** creates the tag key, the reporting category such as `cost_code`. This happens on the tags page at https://claude.ai/admin-settings/tags, under **Organization settings** in claude.ai.
2. The **primary owner** creates the Enterprise Admin API key in claude.ai, in the organization that holds the projects.

The request to the primary owner should list every scope that the script needs, because a scope can't be added to an Admin API key later.